**The `actor_ids[]` filter in Get Cost By Dimension**

`actor_ids[]` narrows the Claude API's beta endpoint `GET /v1/organizations/analytics/cost` to usage attributed to specific identities. Each entry is a tagged ID: `user_...` for a user, `svac_...` for a service account, or `apikey_...` for an API key. An `apikey_` entry matches only usage attributed to the key itself. Usage on that key that is attributed to a user or service account is not matched. The `api_key_ids[]` filter is the one that covers every request a key authenticated.